**Questions and answers about PocketSmith's connector for Claude**

*Who makes it?*

PocketSmith Complete Access is a Claude marketplace connector for PocketSmith. By its own account, PocketSmith is a leading personal finance software with over 380,000 users in 190 countries. The people it says it serves are "Household CFOs", and it offers them forecasting, multi-currency support and flexible budgeting tools.

*Does it only report spending totals?*

PocketSmith says that it does more, and invites users to go beyond "what did I spend?" According to the company's listing, the connector can uncover unusual merchant and timing patterns and show what spending reveals about a person's priorities. The listing also speaks of turning years of financial data into answers, stories and decisions.

*What sort of question is it meant for?*

PocketSmith gives three examples:

- "why does my cash flow dip next month?"
- "what changed our net worth most this year?"
- "what does our spending suggest we valued, and which choices bought us the most joy, ease or security?"

*Can it take me to a report inside PocketSmith?*

Yes. You describe the report that you need to see, and you get a deep link, which is a link to that exact report in PocketSmith.

*What if I don't want Claude to change anything?*

Complete Access gives Claude full secure access to your PocketSmith data. For anyone who doesn't want Claude ever to modify that data, a read-only version of the connector is also available.